A hospital network's IT lead, Marcus, keeps hearing vendors pitch a "router," an "orchestrator" and a "supervisor" for coordinating AI agents. He can't tell whether these are three separate designs or one idea under different labels.

According to Anthropic's guide "Building Effective AI Agents," all three names belong to centralized multi-agent systems. These use a hierarchical pattern: a central supervisor delegates tasks to specialized agents, which creates clear chains of responsibility much like an effective human organization. The names mark slightly different permutations of that central control. Some designs focus mainly on delegating tasks, some on routing decisions, and some on fully orchestrating how the agents interact. Marcus can compare the pitches by asking each vendor which of those jobs its central agent actually performs.